# Decision guide: choosing an authentication setting in Claude Desktop managed configuration

The right setting depends on what Claude Desktop is connecting to.

**Fetching configuration from a bootstrap URL.** Use `bootstrapHeaders` to supply request headers as an object, or `bootstrapHeadersHelper`, a string, for a headers helper script. Version 1.32885.1 (2026-08-18) introduced both. In JSON configuration they are `bootstrap.headers` and `bootstrap.headersHelper`:

```json
{
  "bootstrap": {
    "headers": { "Name": "value" }
  }
}
```

**Signing in to a managed MCP server without registering an OAuth client.** The same release added `hosted` as a `mode` value for `managedMcpServers[].oauth`. The app then uses an Anthropic-hosted client identity, and Anthropic vouches for the client on each token request. The sign-in is pinned to the exact issuer URL or URLs in `authorizationServer`. Two conditions apply: the Claude.ai sign-in is required, and the hosted signer must be enabled for the organization. If either is unmet, `hosted` is not an option.

**Downloading a plugin marketplace from the inference gateway's origin.** When an `allowedPluginMarketplaces` entry has `source` set to `url` and lives on the gateway's own origin, set `credentialKind` to `inferenceCredential`. Added as beta in v1.32352.0 (2026-08-17), this value reuses the bearer credential that the app already presents to the gateway for inference.

**Putting a password in the URL.** This stopped working in v1.32352.0. Managed-config URL settings now reject values shaped like `https://user:password@host…`, and a configuration that relied on one fails to load until the credentials are taken out. The replacements are the two bootstrap header keys above, which need v1.32885.1 or later.